**`headers` and `discover` in `mcp_servers`: fixing HTTP 401 in Claude for M365**

The `headers` of an entry in `mcp_servers` are the first thing to check when that MCP server's connector shows an HTTP 401 error in the Claude for M365 add-in on a third-party platform deployment. Confirm that the header names and values are still valid on the server. An entry without `headers` needs the credential that the server expects added there. If users should sign in to the server with OAuth, put this setting on the entry:

```json
"discover": true
```